`runner_lost` is a value of `CLAUDE_RUNNER_SPAWN_REASON`, the variable that tells a `spawn-runner` hook why a Claude Code self-hosted environment is requesting a runner. It means that the runner holding the session stopped reporting to Anthropic, deregistered, or was deleted. The follow-up is to find what stopped that runner or cut it off from Anthropic: a node eviction, an out-of-memory kill, a spot reclaim, or your own rollout or scale-down. The orchestrator must run Claude Code v2.1.318 or later, and self-hosted environments are in public beta on Team and Enterprise plans.